**Fixing already_registered without abandoning the AWS account**

*S3 External Storage activation fails with `already_registered`. Another Anthropic organization used this AWS account before. Do we need a whole new account?*

No, the account can stay. For Enterprise Frontier Safeguards customer-owned storage (in beta) on Amazon S3, do this:

1. Since another organization has used the AWS account, verify that you deployed Anthropic's setup file for this particular bucket, then call activate again.
2. If `already_registered` persists, pick a new bucket name, give it its own key and its own roles, and register that bucket. This is also the step to take when no other organization has used the account.
3. If the new bucket fails the same way, tell your Anthropic account team.